Claude Tag transcripts, which Claude Enterprise organizations retrieve through the Compliance API remote session endpoints, are not a complete record of Slack activity. The reason is that Claude doesn't receive every Slack post, so some posts never become part of a session. An organization that needs every post has to keep its Slack history alongside any transcripts it exports.